Rain has pushed a food-truck festival back by two weeks. The organisers' Java chatbot answers vendor questions from a site-map PDF that was uploaded to Claude with a ten-day lifetime, and the developer is looking for a way to add more time.

The Claude Files API offers no extension. Once a file is uploaded with `expiresInSeconds`, its expiry can't be changed, and a message that references the file after it has expired fails. The way forward is a second upload with a lifetime that covers the new dates, after which messages point at the ID that this upload returns:

```java
FileMetadata map = client.files().upload(
    FileUploadParams.builder()
        .file(Paths.get("/path/to/site-map.pdf"))
        .expiresInSeconds(2592000L)  // 30 days
        .build());

DocumentBlockParam doc = DocumentBlockParam.builder()
    .fileSource(map.id())
    .build();
```

This uses `client.files()` with no beta header, available from Java SDK 2.56.0. Expiry ends a file's use in messages but is not a guaranteed-deletion control.